A user who knows their ideal customer and wants a list of leads with verified emails is served, in the Meerko plugin for Claude, by a dedicated component. The ideal customer is the starting point and the lead list is the result. The Claude marketplace listing for Meerko, an open-source outbound email plugin, names this component find-leads and notes that it relies on the Meerko MCP (Model Context Protocol) server.